`name` is a body parameter of the Claude API's Update API Key endpoint (`POST /v1/organizations/api_keys/{api_key_id}`), and it sets the name of the API key. Its type is string or null, and it is optional, so a request may omit it. When a string is supplied, it must have a length of at least 1 and at most 500.

```json
{"name": "Developer Key"}
```